**Q: Kotlin LSP plugin for Claude Code: what features do I actually get?**

The plugin's marketplace listing names eight key features. For reading code, Kotlin LSP offers semantic highlighting, documentation hovers, and navigation that reaches both Kotlin and Java sources. While you write, it provides code completion and on-the-fly diagnostics. Changing existing code is supported through code actions with quickfixes and inspections, import organization, and rename refactoring. The listing introduces these as key features that the plugin includes, so they are its headline capabilities in Claude Code. They are powered by JetBrains' official Kotlin Language Server and apply to `.kt` and `.kts` files.